Conductor, Cresta's agent builder, came out of a wish to make a certain kind of judgment available to more teams without each one starting from scratch. That judgment concerns the operating requirements of a customer experience agent. An organization that builds and maintains such an agent must decide what it needs to know, which systems it must access, and where its behavior should be flexible or deterministic.